**I attach a long review checklist as a one-turn system message. If I have to keep sending it in the array afterwards, am I paying for those tokens on every later call?**

You aren't. In the Claude Messages API, token counting follows what renders, meaning the text the model receives. A system message with `clear_at: "next_user_message"` (beta header `mid-conversation-system-clear-at-2026-08-21`) renders only while no user message comes after it. From the request that adds a later user message onward, the checklist is cleared: it adds no input tokens to the response's usage, and none to a token count either.

Costing nothing doesn't make it optional, though. The cleared checklist still belongs to the conversation history, so leave it at its position in `messages` and resend it verbatim on each request.